If Claude Code doesn't start on a Linux host in an SSH remote session and the device runs Claude Desktop 18.57950.2 or later, the host's memory limits are a possible cause. A `ulimit -d` value below 7 GB can be responsible, though only some values in that range cause trouble. The other condition to look for is the setting `vm.overcommit_memory` having the value `2`.